**The `type` key under `stop_details.resumption`**

The `type` key in `stop_details.resumption` sets a client's next move after a refusal on a Claude API request that enables Resumable Messages (beta, header `resumption-2026-10-08`). It has two values:

- `available_on_other_model`: a `token` comes with it, and the client uses that token to hand the turn to another model.
- `unavailable`: no other model can take over the turn.

One rule holds for both values: tool calls that appear in the refused response must not be run.